**Do I have to paste GitHub's signing keys into Terraform so Anthropic trusts our workflows?** I'm new to OIDC and can't find where they'd go.

No keys are needed. In the Anthropic Terraform provider, GitHub's OIDC issuer is declared with a name and a URL, and its signing keys come from OIDC discovery:

```hcl
resource "anthropic_federation_issuer" "github" {
  name       = "github-actions"
  issuer_url = "https://token.actions.githubusercontent.com"
}
```

Check first whether your organization already has an issuer for GitHub Actions. If it does, don't create another. Import the existing one into Terraform and set `name` to the name it already has. Should that issuer back a federation rule with the `org:admin` scope, make any later change to the issuer in the Claude Console.